To begin speech-to-text captions as soon as a Windows app joins a Zoom Video SDK session, the Zoom plugin's C++ example places the start call inside the `onSessionJoin()` callback:

```cpp
void onSessionJoin() override {
    // Start transcription
    m_transcription->StartTranscription();
}
```

The `m_transcription` pointer already exists at that point because the constructor ran `m_transcription = new TranscriptionManager(sdk);`, creating the example's transcription helper class. Both pieces belong to `MyDelegate`, a subclass of `IZoomVideoSDKDelegate`, published with the partner-built Zoom plugin in the anthropics/knowledge-work-plugins repository on GitHub.